A business owner whose contract came back from review with 🔴 or 🟠 issues needs to hear what legal is pushing back on and why. The summary they receive is labeled NEEDS CHANGES and still runs two paragraphs. Its second paragraph counts the items, describes the critical one in plain English and realistically judges whether the counterparty will agree. It opens with this wording:

```markdown
We're going back to them on [N] things before this is ready. The main one:
```

The template belongs to the `stakeholder-summary` skill in the commercial-legal plugin of Anthropic's claude-for-legal repository.